Two environments in Claude Managed Agents (beta) can treat the same agent's web tools differently. In one that uses `unrestricted` networking, the environment puts no bound on `web_search` or `web_fetch`. In one that uses `limited` networking, both tools are subject to the environment's host list. A developer choosing `limited` networking should therefore include the hosts that these tools need when filling in that list, which is named `allowed_hosts`.